# From Approval to Access: Enterprise Frontier Safeguards on Claude Platform

Enterprise Frontier Safeguards (EFS) is a beta program that only companies approved by Anthropic can turn on. Companies on Claude Platform apply in the Verification Portal, Anthropic's site for applying to programs. An approval changes the company's status to eligible and leaves EFS switched off. Two more things must happen before EFS is on: the company accepts the EFS terms, and it sets up a workspace.

The terms have a wider reach than their name suggests. On Claude Platform, a single set of terms covers EFS and also Enterprise Data Controls, which the same application includes. A company that wants either one accepts that set. To do so, it confirms the program requirements and then accepts the terms in the portal. The requirements can take time to meet, so a company that plans to accept should prepare for them while its application is still in review.

Confirmation of access appears in the Claude Console. When the Programs page at platform.claude.com/settings/programs shows **Configure**, the company has access.

What follows depends on which capability the company uses. A company that uses EFS goes on to add cloud resources, the next stage of EFS setup. A company that uses only Enterprise Data Controls doesn't need a storage bucket of its own.

For an EFS company on Claude Platform, the full order is approval, acceptance of the terms, **Configure** on the Programs page, and then cloud resources. EFS stays off until a workspace has been set up as well.